At an architecture firm, a backend developer runs two services that both handle drawings stored through the Claude API's `/v1/files` endpoints. One service keeps failing to find a file, and he wants to learn whether it was never uploaded or was later removed.

He can check the Claude Compliance API activity feed, `GET /v1/compliance/activities`, which logs file operations under three activity types:

- `platform_file_uploaded`: a file was uploaded via `POST /v1/files`.
- `platform_file_content_downloaded`: content was downloaded via `GET /v1/files/{file_id}/content`.
- `platform_file_deleted`: a file was deleted via `DELETE /v1/files/{file_id}`.

To look for removals, he filters by type:

```http
GET /v1/compliance/activities?activity_types[]=platform_file_deleted
```

The feed is paginated, and a short page doesn't mean the end, so he continues until `has_more` is `false`.